For a meetup talk, a developer is making slides about her chess-coaching bot. The bot will soon keep notes on each player's favourite openings between lessons, and one slide summarizes the properties of the Claude feature that makes this possible. Her draft line reads "zero data retention: yes."

The feature is the memory tool, used through the Messages API, which lets Claude save files and read them back in later conversations. Her line is incomplete. The memory tool is eligible for zero data retention (ZDR), but restrictions apply to the models designated as Covered Models. An accurate slide says "ZDR: eligible, with restrictions for Covered Models."

Availability is a separate matter. The memory tool works with all models, yet that doesn't remove the ZDR restriction, so she should check whether the bot's model is a Covered Model before describing her own setup.